A freelance consultant, Jonas, tests a review agent on his laptop, where he has connected several external tool servers and tuned local settings. He will run it on a timer on a bare server and wants both machines to behave alike.

Two `ClaudeAgentOptions` fields in the Claude Agent SDK for Python handle this, as the Claude Cookbook's scheduled repository reviewer shows:

```python
strict_mcp_config=True,
setting_sources=[],
```

`strict_mcp_config=True` limits the session to the MCP servers that the configuration itself declares, which is none for this reviewer. Without it, MCP servers configured on the machine or account attach to the session, and their tool definitions enter every request.

`setting_sources=[]` keeps the run off the machine's filesystem settings, so the review behaves the same on a laptop and on the box that runs the cron job. It also keeps the reviewed repository's own `.claude/settings.json` and `CLAUDE.md` out of the session, so that repository cannot configure its reviewer.